An app may have a working loop that passes declined requests from `claude-haiku-5-5` to `claude-sonnet-5-5`, yet one group of refused Claude requests should not go through it. Those requests have their own procedure for refusals and fallback, and the app follows it instead. The group is defined by a single trait: the request that came back with `stop_reason: "refusal"` turned on Resumable Messages.